**What the model answer in a source-handling example should do**

*I'm writing a sample reply to teach Claude Fable 5.1 to treat search results well. What does Anthropic's own sample count as good?*

Anthropic's sample has a user ask how two news outlets covered a bridge closure. Its `<rationale>`, the tag that explains the verdict, opens with "CORRECT:" and credits the reply on these points:

- It is built around where the outlets agree and where they differ, and it does not step through either article.
- Each outlet's reporting gets one or two sentences of the assistant's own indirect speech.
- Exactly one short phrase from one source is quoted and marked: "entirely foreseeable."
- All other claims are reworded.
- The reply is still specific and complete.

Aim your own sample at those same qualities.